**Plugin archive download returns 400**

*`GET /v1/organizations/plugins/{plugin_id}/versions/{version}/content` gives 400 with `cmek_key_network_blocked`. Listing works. Claude Enterprise, Plugins API. Why?*

Your organization's customer-managed encryption key is unavailable. A plugin version's files are encrypted with that key, and while it is unavailable the Plugins API answers archive downloads with `400` and one of two codes: `cmek_key_disabled` or `cmek_key_network_blocked`. The working list call is consistent with this. Reads and lists normally still succeed without the key, returning the encrypted fields (`display_name`, `description`, `manifest_version`, `release_notes`, and `components`) as `null`. Downloads of the version's files get an error instead. Once the key is restored, the condition clears and you can request the archive again.